A wrong rubric or a wrong expected value can misdirect every round of improving a Claude-powered app against an eval: the developer keeps chasing a harness fix when the fault lies in the measurement. To catch this early, pick a few of the baseline cases with the lowest scores and compare three things: what the model actually produced, how the judge reasoned, and what the ground truth says. This review is the spot-check of grading on baseline failures.